Working from a train with patchy Wi-Fi, Oskar tries to send a job to a Claude Code cloud session and sees:

```text
Couldn't verify your organization's policy for cloud sessions. Check your network connection and try again.
```

He worries that his company has blocked him. The message doesn't say that. It means Claude Code couldn't load the organization's policy for cloud sessions, and this wording appears while the policy request hasn't finished. An actual denial begins `Cloud sessions are disabled by your organization's policy.`

The fix is to check the network connection and try again. If Oskar is inside a running session, he restarts Claude Code first. On versions before v2.1.296, the same message also covered policy requests that had already failed.